**My impression is that Syracuse's digital chief sees AI in education as purely a student issue. Have I got that right?**

No, Jeff Rubin argued nearly the opposite. As Senior Vice President and Chief Digital Officer at Syracuse University, he led the rollout of Claude to every student, faculty member and staff member. In Anthropic's customer Q&A, he said that people in the AI debate are so focused on students that they forget the other half of the work: "we've got to educate the educators." He made the remark while answering a question about cheating, in which he also said faculty have to be shown how to change assessment in the age of AI.